**Q: How do I know that nothing is still running before I upgrade self-hosted Claude Managed Agents?**

First cut off new work: stop your clients from sending messages. Then open a second terminal that points to your own server and list the active sessions:

```bash
ant beta:sessions list --status running
```

Keep rerunning the command until it shows no running session. If a session doesn't finish on its own, interrupt the agent.

This draining step is the same on Kubernetes and on Docker Compose. It comes before you stop any sandboxes, and your server stays up throughout.